The agent tools in the Cloudflare Worker self-hosted sandbox demo of anthropics/claude-quickstarts operate on a fake filesystem. Five of them, `read`, `write`, `edit`, `glob` and `grep`, work on a `Map<string, string>` held in the Durable Object that acts as the session's runner. The `bash` tool executes nothing and returns a "not available" stub. The demo's README directs anyone who needs a real shell to the Containers, Vercel, Modal or Daytona variant.